Olu is a backend developer parsing the list of token issuers for his Anthropic organization. His code assumed the body was a bare array, and his loop over it fails.

The response of List Federation Issuers, the Claude API's beta organization endpoint `GET /v1/organizations/federation_issuers`, is an object with two fields. The `data` field is an array of `BetaFederationIssuer` objects, one per federation issuer. The `next_page` field is a string or null: an opaque cursor for the next page, or null if no more results remain. An abbreviated example looks like this:

```json
{
  "data": [
    { "id": "fdis_01SDCCSbTxrXDpWc1phhtcfK", "name": "github-actions", "type": "federation_issuer" }
  ],
  "next_page": "next_page"
}
```

Olu should iterate over `data` and type `next_page` as nullable. The call itself needs an OAuth access token with the `org:admin` scope, not an Admin API key.